# Broadcast and Targeted Commands Compared: Zoom Video SDK on Linux

On the Zoom Video SDK command channel, which carries custom messages between participants, the first argument of `sendCommand` decides who is addressed. The Zoom plugin's Linux example in the `anthropics/knowledge-work-plugins` repository uses both forms and wraps them in a `CommandHandler` class.

| | Broadcast | Targeted |
|---|---|---|
| SDK call | `sendCommand(nullptr, msg)` | `sendCommand(user, msg)` |
| Recipients | All participants | One user |
| Wrapper in the example | `SendToAll` | `SendToUser` |
| The plugin's assessment | More reliable | Risky, because the user pointer may be stale |

**What they share.** Neither form reaches beyond the current session. The channel is session-scoped, so a broadcast to all participants covers the participants of the same session, and nothing spans different sessions.

**Where targeting appears.** The example's ping/pong logic replies to a single participant. Its `HandleCommand` method looks for a JSON-formatted ping and answers the sender alone:

```cpp
void HandleCommand(IZoomVideoSDKUser* sender, const std::string& cmd) {
    // Parse JSON commands
    if (cmd.find("\"type\":\"ping\"") != std::string::npos) {
        m_cmdHandler->SendToUser(sender, "{\"type\":\"pong\"}");
    }
}
```

**Where targeting can break.** According to the plugin's troubleshooting notes, a call such as `sendCommand(userPtr, msg.c_str())` can fail when that user has disconnected, since the pointer may then be stale. The fix they recommend is the broadcast call `sendCommand(nullptr, msg.c_str())`, which needs no user pointer.